**Code review: a teammate wants to delete the `setPropagator` line**

*Our OpenTelemetry bootstrap for the Anthropic PHP SDK is written by hand with `Sdk::builder()`. A colleague says the propagator call is redundant because OpenTelemetry always installs one by default. Is he right?*

He isn't, not for this kind of setup. When OpenTelemetry for PHP is built in code, it registers no propagator (the component that carries trace context in request headers). A tracing setup for the Anthropic PHP SDK therefore adds one to the builder chain explicitly:

```php
use OpenTelemetry\API\Trace\Propagation\TraceContextPropagator;
use OpenTelemetry\SDK\Sdk;

Sdk::builder()
    ->setTracerProvider($tracerProvider)
    ->setPropagator(TraceContextPropagator::getInstance())
    ->buildAndRegisterGlobal();
```

Leave the line in. A short comment above it, saying that a code-built OpenTelemetry for PHP has no propagator otherwise, will explain it to the next reviewer.